Developers who want to build frontier agents are pointed by Anthropic to a single offering in which the models, the harnesses, the context management and the infrastructure are meant to operate together. That offering is the Claude Platform. A developer choosing a model there picks among Haiku 5.5, Sonnet 5.5, Opus 5.5 and Fable 5.1, the four models that its lineup names.